**Concrete use cases for ShipBob's Claude connector?**

ShipBob's listing for its Claude connector names three. The first is spotting SKUs (stock-keeping units, the individual items you track in inventory) that are about to stock out. The second is investigating orders in exception. The third is pulling transit breakdowns of last week's shipments. All three rest on the live access the ShipBob connector gives Claude to orders, inventory, products and shipments across every channel and fulfillment center on the merchant's account. ShipBob frames these as questions you put to Claude in place of building a report or opening a dashboard.